**Telling a renamed credential from a replaced secret**

Renaming a Claude Tag Bundle credential, changing its hosts or changing its `auth` records `ccr_agent_proxy_credential_updated` in the Activity Feed. Replacing its secret outside the Claude Tag API (beta, Claude Enterprise only) has a separate event, `ccr_agent_proxy_credential_rotated`. The start and end of a credential's life have their own names too: adding one records `ccr_agent_proxy_credential_created`, and deleting one records `ccr_agent_proxy_credential_deleted`.